# Decision Guide: Group Membership in the Claude in Office Bootstrap Reference Server

The Python bootstrap example in Anthropic's anthropics/financial-services repository serves the Claude in Office `/bootstrap` endpoint. It validates an Entra ID token and uses a table named `RULES` to decide which skills and MCP servers an employee gets. The server learns which groups an employee belongs to from the `groups` claim, a field inside the token. The questions below determine what an administrator needs to change.

**Do your tokens contain the `groups` claim?** Entra tokens do not include it by default. To enable it for your app, go to *App registration → Token configuration → Add groups claim*.

**Does your tenant emit the claim?** If it does, the server reads group membership from the token and `app.py` can stay as it is. The example's README says that everything you need to change lives in `config.py` and that `app.py` should not need edits.

**What if your tenant does not emit it?** This is the exception that the README gives to leaving `app.py` alone. Find the `groups = ...` line in that file and swap it for a lookup against your organization's internal directory.

**Do the names in `RULES` belong to your organization?** As shipped, the group and user names in the table are placeholders. Replace them with your real Entra Object IDs, which are GUIDs.

**Where should the rules live?** The example keeps `RULES` in memory. The README advises swapping that in-memory table for your real source of truth, such as a database or a config service.